**Is a thinking block's signature corrupt when Claude rejects it?**

*First week with the Claude API. My Claude Sonnet 5.5 chat worked for a few turns, then returned the 400 below. Did the signature get mangled?*

```text
messages.1.content.0: Invalid `signature` in `thinking` block. The block is bound to a different conversation. Remove the block, or set `thinking.block_binding.prefix_mismatch_behavior` to "drop_block".
```

This wording points at the block's surroundings. Claude Sonnet 5.5 has preserved thinking, and the API runs a prefix check on the thinking blocks you send back, comparing what comes before each one. Your block failed it for one of two reasons: something earlier in the request changed after Claude produced the block, or a thinking block that sat between others was omitted or moved. Read the whole message, because it can continue by naming what changed, such as `system` or `tools`.